**Q: How does Claude decide to point someone at QuickDesign's MCP connector rather than the command-line tool?**

The quickdesign skill gives Claude a list of cues. QuickDesign can be reached through a local CLI or through a remote MCP server, and the skill says the MCP path is likely the right suggestion when the user:

- says they are on claude.ai, "from the web" or "in the browser";
- doesn't want to install anything, or isn't on their dev machine;
- is in Claude Desktop and doesn't want to deal with config files, since Desktop's GUI connector works with the same OAuth flow;
- asks about brand research, cost lookup or generation without running a terminal.

Someone who writes "I'm not on my dev machine" would therefore be pointed to the connector at `https://app.quickdesign.io/api/mcp`.